**What is the openshell-policy example in claude-quickstarts actually trying to achieve?**

The reference at `managed-agents/self-hosted-sandboxes/openshell-policy` in the anthropics/claude-quickstarts repository runs Claude Managed Agents sessions with each session's tools inside an NVIDIA OpenShell sandbox. It sets out four goals. First, a person decides the most access each kind of agent may ever have, which is called its ceiling. Second, no sandbox runs a policy unless OpenShell's prover has proved that policy to be inside the ceiling. Third, within the ceiling, a kind of agent starts with what its sessions were seen to use, which is worked out in staging and merged by a person. Fourth, every step is recorded.